"Lost in the middle" refers to the risk that an AI model misses an important instruction buried in the middle of a long document. Claude Academy's AI Capabilities and Limitations course offers a test for it. Bury one specific instruction in the middle of a longer text and ask a question whose correct answer depends on it. Then move the instruction to the very top, ask again, and compare the two answers.